**Q: I set `max_usd_per_pr` for our bots, so that replaces the repo's spend cap and is the only cost on those PRs, correct?**

Not correct on either point. `max_usd_per_pr` in `.claude/skills/steward/SKILL.md` limits what Claude Code's PR Steward spends on each pull request from a listed bot, but the repository's spend cap and your organization's limits still apply alongside it. Each PR Steward session starts with the spend cap or what's left of the pull request's limit, whichever is lower. The spend cap is set in the repository's **Edit** dialog on the **Claude Ship** page.

Code Review can add a separate cost. Where reviews run after every push, a push from PR Steward can start a review, and that review has its own cost.